**Could someone show me a complete tool schema for pulling the title, author and topics out of an article with Claude on Amazon Bedrock? I'm unsure how to express the list of topics.**

This Python definition does it with a tool named `article_details`:

```python
article_details_schema = {
    "toolSpec": {
        "name": "article_details",
        "description": "Extracts key information from an article",
        "inputSchema": {
            "json": {
                "type": "object",
                "properties": {
                    "title": {
                        "type": "string",
                        "description": "The title of the article"
                    },
                    "author": {
                        "type": "string",
                        "description": "The author's name"
                    },
                    "topics": {
                        "type": "array",
                        "items": {"type": "string"},
                        "description": "List of key topics mentioned"
                    }
                },
                "required": ["title", "author", "topics"]
            }
        }
    }
}
```

`title` and `author` are plain strings. The list of topics is an `array` whose `items` are strings. All three fields appear in `required`, and Claude's call to this tool carries the extracted values as its arguments.